**Move to cloud** is an option in a Claude Cowork scheduled task's menu that moves a task saved on the computer to the cloud. Claude Desktop can also make this move automatically while the app is open. A task that uses a folder still needs the computer afterward. Be aware that after a move, the task's runs can read, change, and run commands on files in the task's folders without waiting for anyone's approval, whatever the task's permission mode. They delete files in those folders only after a person approves.